Missing or conflicting commercial terms should stay visible on a manufacturing quote. A blank payment, freight, packaging or liability term is priced against the plant's own standard, but the assumption is written on the exclusions list and the missing-register row is kept. A stated term is copied in unchanged, and where `customer-inquiry-intake` marked it as clashing with the plant's standard, the flag follows it to the exclusions list, since the clash "does not resolve itself by arriving here." These are instructions to Claude in the quote-build skill of Anthropic's Claude for Manufacturing plugin.